The Alpha Vantage MCP Server, a plugin in the Claude marketplace, lets a user query 50+ technical indicators. RSI, MACD, moving averages, Bollinger Bands and VWAP are among those it names. Its tool list includes `AD`, `ADOSC`, `ADX`, `ADXR`, `APO`, `AROON`, `AROONOSC`, `ATR`, `BBANDS`, `BOP`, `CCI` and `CMO`.